**New to this package, so sorry if it's basic. I heard one update let you send a workspace ID in more places than before. Which update of the AWS TypeScript package was it?**

It was version 0.7.0, released on 2026-09-04. That version of the AWS SDK package in Anthropic's TypeScript SDK repository (`packages/aws-sdk` in `anthropic-sdk-typescript`) added API support for sending a workspace ID on more endpoints. The change widened the set of endpoints covered, and it was the one feature listed for the release. To check whether your copy came before this change, compare version numbers: 0.6.0 (2026-06-30) and anything earlier were published ahead of it.